# Questions and answers on formulas in the dcf-model skill

The dcf-model skill belongs to the model-builder plugin in Anthropic's anthropics/financial-services GitHub repository and directs Claude in building discounted cash flow (DCF) valuations.

**How is free cash flow calculated?**
Unlevered FCF is NOPAT (net operating profit after tax) + D&A − CapEx − Δ NWC, written for example as `=E57+E58-E60-E62`. D&A is revenue multiplied by a percentage (`=E29*$E$21`), and CapEx follows the same shape (`=E29*$E$22`). The change in net working capital applies its percentage to the change in revenue: `=(E29-D29)*$E$23`. Each percentage sits in a consolidation column, a set of INDEX formulas that pull from the selected scenario. Claude is told to confirm the scenario block rows and build those columns first.

**What does a cell in the WACC vs terminal growth table compute?**
It recomputes the implied share price. The cell sums the present values of the FCFs at the row's WACC (the discount rate), adds the terminal value at that WACC and the column's growth rate, subtracts net debt and divides by shares. The WACC reference points to the row header, such as `$A88`, and the growth reference points to the column header, such as `B$87`.

**How are the header values chosen?**
They are symmetric around the base case: `axis_values = [base - 2*step, base - step, base, base + step, base + 2*step]`. An odd number of values guarantees a center cell. In the skill's illustration, a 9.0% base WACC yields rows from 8.0% to 10.0%, and 3.0% base terminal growth yields columns from 2.0% to 4.0%, both in 0.5-point steps.

**Can some cells be left for the user to fill?**
No. The skill requires a formula in all 75 cells, across three tables of 25, written programmatically with a nested Python loop over row and column values. Skipping the step or leaving placeholder text is forbidden.